Anthropic can disable an organization for more than one reason, and the Claude API's Create a Message endpoint singles out trust and safety cases with their own 400 error. That error may carry an `appeal_url`, the place to file an appeal, though the field is not always present. Billing and other causes of disablement never produce this code, which is `organization_on_hold`.